**What archiving prevents, what it costs, and who can do it**

Archiving a paused agent's session on a self-hosted Claude Managed Agents server stops an interrupted call from being repeated. The cost is permanence: there is no undo, and `/workspace` can be lost at the stack's next check, which may come immediately. The order is therefore to complete all the sandbox stop steps, copy the files, and archive last. Under the built-in roles, a pause set by an administrator means that only an administrator can archive the session.